Two processes could end up writing to one conversation in Claude Code before v2.1.248: a user resumed a stopped background session's conversation in another terminal, then opened its row in agent view (`claude agents`, research preview). Version 2.1.248 blocked that second open. The row no longer showed under `Working` and read `Open in a terminal`, and an attempt to open it was refused with `Can't open — this session is running in another terminal`.